**Which failures does the SDK thread helper leave to me?**

*quick q: SDK thread helper for Claude message threads, can I delete my own recovery code?*

Only part of it. In the message threads beta (`message-threads-2026-08-12`), when a continue request returns the 404 `thread_not_found`, the helper sends one create request by itself with the full conversation, leaving out the `cache_control` breakpoints of earlier turns.

Two gaps remain. That automatic replay can include a response that stopped with `schema_enforcement_failed` (a stop that models later than Claude 5.5 can return when output doesn't match your schema), and such a response should be left out of a new thread. Also, the helper doesn't retry a continue request after its stream drops, so keep your handling for interrupted streams.